**`/v1/vaults/{vault_id}`: three methods on one vault**

`/v1/vaults/{vault_id}` addresses a single vault in the Claude Managed Agents API (beta), a vault being a store of credentials that Anthropic manages for the developer. Three HTTP methods are accepted there. `GET` returns the vault's details and is called GetVault. `POST` updates the vault under the name UpdateVault. `DELETE` deletes it, and that operation is DeleteVault.

```
GET    /v1/vaults/{vault_id}   # GetVault
POST   /v1/vaults/{vault_id}   # UpdateVault
DELETE /v1/vaults/{vault_id}   # DeleteVault
```